KPMG, a professional services firm providing audit, tax and advisory services, had already begun applying Anthropic's Claude to its own operations by the time of an interview that Anthropic published on November 23, 2026. Todd Lohr, KPMG US Vice Chair and Head of Client Technology & Innovation, said the firm had started to put Claude to work "to build AI-native ways of working in our business." He named two areas specifically: tax and private equity.